Group HD in Zoom Meetings, meaning the meetings product and not the SDK, allows a maximum of 2 video participants. The limit is the same at 720p and at 1080p, according to the HD video resolution guide in the Zoom plugin for Claude. The guide flags one consequence as key: "If a third participant turns video on, quality reverts to standard definition."